The `fallbacks` parameter, set to `"default"`, takes a request that Claude Fable 5.2 declined and runs it again on another model:

```text
fallbacks: "default"
```

It is a beta feature on two platforms, the Claude API and Claude Models on Google Cloud (Anthropic managed). Requests that use it must send the `server-side-fallback-2026-07-01` beta header. Building a retry in application code is the other way to get a second attempt.